**We have a research agent on `claude-opus-5-6` that chains lots of tool calls, and each job has a fairly fixed cost ceiling. Good candidate for a task budget?**

It matches the intended use closely. Task budgets (beta on the Claude API, header `task-budgets-2026-03-13`) give Claude an advisory token allowance for an agentic loop. They work best where Claude makes multiple tool calls and decisions before finalizing its output and waiting for the next human response.

Three situations call for one. The first is a long-horizon task where Claude should regulate its own token spend. The second is your case: a predictable per-task cost or latency ceiling to enforce. The third is wanting `claude-opus-5-6` to finish gracefully near the budget, summarizing findings or reporting progress, instead of cutting off in the middle of an action.